Three lines is the most a comment should run on a non-public symbol in the Anthropic SDK for Python, and a longer one is raised in review as Important. A comment that only repeats what the code already says earns that rating as well. Both comment checks appear in REVIEW.md, the review instruction file kept in the anthropics/anthropic-sdk-python GitHub repository.